The Social Posts Skills - Automations.app plugin, according to its Claude marketplace listing, spans a wide stretch of organic social post work. The listing names briefs, hooks, copy variants, carousel storyboards, short-video captions, threads and repurposing. It goes on to calendars, accessibility, community drafts, UGC rights, analytics, experiments, link and CTA review, and editorial approval. These areas are handled by the plugin's 15 platform-neutral Agent Skills.